On her laptop, under an administrator role, a developer's crossword-clue generator runs fine. Deployed under a hand-written IAM policy that allows `aws-external-anthropic:CreateInference`, it gets a 403 `permission_error`.

Claude Platform on AWS requires two AWS STS actions of every caller, whether it uses SigV4 or an API key, because the gateway calls STS as that principal to get a JWT it forwards to Anthropic. Administrator access includes both actions, as do `AnthropicFullAccess`, `AnthropicLimitedAccess` and `AnthropicReadOnlyAccess`. A custom policy must grant them itself, and the error message names the denied action. She adds these statements:

```json
[
  {
    "Effect": "Allow",
    "Action": "sts:TagGetWebIdentityToken",
    "Resource": "*"
  },
  {
    "Effect": "Allow",
    "Action": "sts:GetWebIdentityToken",
    "Resource": "*",
    "Condition": {
      "ForAnyValue:StringEquals": {
        "sts:IdentityTokenAudience": [
          "https://api.anthropic.com",
          "https://platform.claude.com"
        ]
      },
      "StringEquals": {
        "aws:CalledViaLast": "aws-external-anthropic.amazonaws.com"
      }
    }
  }
]
```

The conditions allow the token only when the gateway makes the call and names one of Anthropic's two audiences.